# Change-window runbook: putting a workspace under your own key

Use this runbook when an Organization Admin on Claude Platform brings a prepared Azure Key Vault key into service. The feature is CMEK (customer-managed encryption keys), and all steps happen in the Claude Console.

| Stage | Action | Signal to proceed |
| --- | --- | --- |
| 1. Locate | Open `https://platform.claude.com/data-controls/retention#encryption-keys` on the Data retention page. | The **Encryption keys** section is visible. If it isn't, set the top dropdown to **Organization**. |
| 2. Register | Click **Add key**, enter a **Display name**, select **Azure Key Vault**, and click **Continue**. Enter the key details and click **Add**. | The key is in the list. |
| 3. Test | Click **Verify** on the key's row. | **Connected** appears. Stop and troubleshoot on **Connection failed**. |
| 4. Go or no-go | Confirm the workspace and the key with the change approver. | Approval is given. |
| 5. Attach | Select the workspace in the dropdown at the top of the page. Under **Encryption key**, pick the key and click **Save**. Tick the checkbox stating that you have read the CMEK documentation, then click **Confirm**. | **Workspace settings updated.** appears. |
| 6. Observe | Open your cloud provider's audit log. | Anthropic's calls to the key show up once the key takes effect. |

**Rollback: none.** Stage 5 is permanent. An attached key can't be taken off the workspace or swapped for another one. Deleting the key leaves Anthropic unable to recover the data that it protects, which is why stage 4 comes before the attachment.

**Precondition for stage 6.** The vault needs a diagnostic setting for the `AuditEvent` log category. Without one, Anthropic's key operations leave no audit trail.